**An assistant that either texts the user or looks up a customer**

Every turn of the Claude Cookbook's SMS assistant ends in one of two actions: a text message goes out, or customer data is retrieved for a username. The first action is the tool `send_text_to_user`, and the second is `get_customer_info`. What rules out a non-tool reply is the Claude API setting `tool_choice={"type": "any"}`, which obliges Claude to pick one of the provided tools. The Python example runs on Claude Haiku 5.5 (`claude-haiku-5-5`), since a forced choice like `any` triggers a 400 error on Claude Opus 5.5, Claude Sonnet 5.5 and Claude Fable 5.1.